To install Claude Desktop for everyone on a Windows PC, run Claude Setup as SYSTEM and leave off `--exe`. The flag stopped working in that context on 2027-01-05: with v20.24353.0, an administrator install no longer went ahead as SYSTEM, on a different account's desktop, or in a scheduled task that has no desktop, whenever Claude Setup was given `--exe`.